**Pairing session: an approval step before each tool runs (Anthropic Java SDK)**

Mara's build assistant had to ask an operator before restarting any job. Her colleague Tomas first suggested the SDK's tool runner, which executes tools and returns their results to Claude on your behalf. She pointed out that the runner is the right pick when custom control over execution is unnecessary, and an approval gate is such control. They wrote the beta Messages loop by hand, with `Model.CLAUDE_OPUS_5_6` as the model.

Tomas began with an `if`. Mara changed it to a `while`, because the model may ask for another tool once it has seen a result:

```java
while (response.stopReason().map(BetaStopReason.TOOL_USE::equals).orElse(false)) {
    List<BetaToolUseBlock> calls = response.content().stream()
        .flatMap(contentBlock -> contentBlock.toolUse().stream())
        .toList();
    List<BetaContentBlockParam> toolResults = buildResults(calls);

    createParamsBuilder
        .addMessage(response)
        .addUserMessageOfContentBlockParams(toolResults);
    response = client.beta().messages().create(createParamsBuilder.build());
}
```

Their helper `buildResults` produces one `tool_result` block per `tool_use` block, declined calls included, and all of them travel in one user message. Tomas wanted to strip thinking blocks from the stored response, but Claude's turn goes back unchanged through `addMessage(response)`, ahead of the results.

For each call named `restart_job`, the helper uses `input(Class<T>)` to parse the JSON parameters into their `RestartJob` tool class. That gives the operator prompt a typed object to show before `execute()` runs. `operatorApproves` and `JobOutcome` are their own code:

```java
RestartJob tool = toolUseBlock.input(RestartJob.class);
if (tool == null) {
    return new JobOutcome("unknown");
}
return operatorApproves(tool) ? tool.execute() : new JobOutcome("declined");
```